**Keeping thinking valid when a tool definition is updated**

An updated tool description can cost a running conversation its earlier reasoning on Claude models with preserved thinking, such as Sonnet 5.5 and later, because the Claude API checks thinking blocks against the tools that were present when they were produced. One remedy is to keep the text each tool had and resend exactly that text until the conversation ends. The definition may be out of date, but it passes the check. This freeze is the recommended fallback. A changed definition should instead be sent by value wherever the platform offers the `inline-tools-2026-09-15` beta.